**Decision guide: does Adspirer Advertising Agent cover your setup?**

Four questions help match the Adspirer Advertising Agent plugin, as its Claude marketplace listing describes it, to an advertiser's needs.

**Where do your ads run?** Compare your accounts with the platforms that the listing names. They are Amazon Ads, ChatGPT Ads, Google Ads, LinkedIn Ads, Meta (Facebook and Instagram) Ads, Microsoft Advertising (Bing), TikTok Ads and Walmart Connect. An advertiser on Instagram is covered by the Meta entry, and an advertiser on Bing is covered by the Microsoft Advertising entry. All eight can be run from Claude, according to the listing.

**How does Claude connect to them?** The plugin works through an MCP (Model Context Protocol) server that Adspirer hosts. Claude is the place where you work, and Adspirer's server is the route by which campaigns are run.

**Do you want analytics data alongside the ads?** The listing states that the plugin can also read Google Analytics 4 and Search Console. For these two it describes reading, which differs from the running of campaigns that it describes for the ad platforms.

**Which jobs do you need done on existing campaigns?** If you suspect that part of the budget brings no return, the listing says the plugin can find wasted spend. If you doubt that results are being recorded properly, it lists an audit of conversion tracking. If the ads need new text, it lists the writing of on-brand ad copy.